**Exact beta string and syntax for server-side refusal fallbacks in C#?**

The beta is `server-side-fallback-2026-07-01`, and it goes on the beta messages call (`client.Beta.Messages`) of the Anthropic C# SDK. A refusal fallback is a model that re-serves a declined request. There are two ways to write it, and both take that one beta.

The API's `"default"` form:

```csharp
Fallbacks = new Default(),
Betas = ["server-side-fallback-2026-07-01"],
```

The array form, where you name the fallback model:

```csharp
Fallbacks = new([new("claude-opus-4-8")]),
Betas = ["server-side-fallback-2026-07-01"],
```

Each form is documented only for the Claude API and Claude Models on Google Cloud (Anthropic managed). Sonnet limits the array: `claude-sonnet-5-5` may name only `claude-sonnet-5`, and `claude-sonnet-5-6` may name only `claude-sonnet-5-5` and `claude-sonnet-5`.